Trail maps at a ski resort change every winter, and the developer of its guest assistant tracks what was uploaded for Claude in a hand-edited spreadsheet that has drifted out of date. The Claude Files API can report and clean up its own contents. Three Python SDK calls cover the housekeeping:

```python
client = anthropic.Anthropic()

files = client.files.list()                      # list uploaded files
file = client.files.retrieve_metadata(file_id)   # information about one file
client.files.delete(file_id)                     # delete it from the workspace
```

Here `file_id` is the `id` returned when a map was uploaded. The list call returns the first page of results, which holds 20 files by default. Checking a map's metadata before removing it is worthwhile, since deleted files cannot be recovered. Uploaded files also cannot be modified or renamed, so a revised map means uploading a new file and deleting the old one.